A legal operations manager is writing an internal guide for the paralegals on his team, and he wants an exact inventory of what a patent add-on for Claude exposes. A general description won't do, because the guide has to use the real names.

The Solve Intelligence plugin, which connects Claude to Solve Intelligence for patent workflows, lists nine tools in the Claude marketplace. A tool is a named function that the plugin makes available in Claude. The nine are:

```
search_patents
get_patent_content
search_npl
lookup_patent_search_entities
list_patent_law_and_standards
read_patent_law_and_standard
search_patent_law_and_standards
grep_patent_law_and_standards
get_patent_search_guidance
```

He can copy these into the guide as written. One spelling needs care: `read_patent_law_and_standard` ends in the singular "standard," while the list, search and grep tools with similar names end in the plural "standards."